**How far back does Opus and Sonnet support for structured outputs go?**
*We still run `claude-opus-4-5-20251101` for one job.*

That model is covered, and it's the oldest Opus on the list. Structured outputs, which make a response conform to your JSON Schema, work with seven Opus models: `claude-opus-5-6`, `claude-opus-5-5`, `claude-opus-5`, `claude-opus-4-8`, `claude-opus-4-7`, `claude-opus-4-6` and `claude-opus-4-5-20251101`.

The Sonnet family has four: `claude-sonnet-5-6`, `claude-sonnet-5-5`, `claude-sonnet-5` and `claude-sonnet-4-6`.

Support doesn't mean identical schema handling across all eleven. Some rules and limits differ on Claude 5.5 and earlier models, so retest a schema when you move it between, say, `claude-opus-4-5-20251101` and `claude-opus-5-6`.